**Worked example: ranking support issues with Rippit**

The Claude marketplace listing for the Rippit plugin offers this example prompt:

> Read every support ticket from last quarter and rank the product issues driving the most volume.

Support tickets are unstructured text, which makes them hard to count and rank as they stand. With Rippit, Claude can create an AI table, meaning a table that reads every record and turns unstructured text such as tickets, calls and documents into structured columns. For this prompt, a column might hold the product issue that each ticket raises, which gives Claude something to rank.

Someone reading the ranking may want evidence for the top issue. Every finding in Rippit links back to the rows behind it, so Claude can quote the exact ticket. It can also read full conversations and pull the verbatim quotes that support a finding. The plugin has four tools for conversations and quotes:

- `read_conversations`
- `show_conversations_preview`
- `find_quotes`
- `get_quotes_status`

Two further example prompts appear in the listing. One reads, "Upload this CSV of lost deals and tag each one by the reason the customer gave." The other reads, "Compare competitor pricing pages with what customers say about price". Findings for those requests link to their underlying rows in the same way, so Claude can cite the specific call or document involved.